No status code and no error body come back when a Claude API call times out or the network fails. The latest Anthropic Python SDK signals that case with `anthropic.APIConnectionError`. Errors that do have a response end up, if no narrower branch takes them, in a closing `anthropic.APIStatusError` branch. Streaming code shouldn't rely on the connection branch for a link lost in mid-stream: the API's in-stream error event never arrives, and that branch might miss the failure.

```python
client = anthropic.Anthropic()

try:
    client.messages.create(
        model="claude-opus-5-6",
        max_tokens=1024,
        messages=[{"role": "user", "content": "Draft a greeting"}],
    )
except anthropic.APIConnectionError:
    print("No response from the API")
except anthropic.APIStatusError as e:
    print("Error response:", e.type)
```